**Filling in the region when naming a workspace**

While reviewing a teammate's AWS policy for a car-wash chain's booking bot, a developer notices two colons side by side in the workspace identifier. The teammate left the region blank, assuming it was optional.

On Claude Platform on AWS it is never blank. The IAM resource type is `workspace`, and its ARN, the identifier by which AWS refers to the resource, has this shape:

```text
arn:aws:aws-external-anthropic:{region}:{account-id}:workspace/{workspace-id}
```

`{region}` is always populated, and it has to be the region that the workspace is bound to. `{account-id}` is the AWS account ID. For `{workspace-id}`, the teammate needs the tagged ID beginning with `wrkspc_`, which is easy to find: the booking bot already sends that exact value in its `anthropic-workspace-id` header. Adding the workspace's region and copying the header value completes the ARN.